**If Claude asks its memory tool for a file somewhere else on my server, does the Claude API block that?**

Blocking it is your job. The memory tool, which lets Claude save and reread files across conversations, works client-side: Claude only requests an operation, and your code runs it against storage you control.

Setup therefore has two steps. First you add `{"type": "memory_20250818", "name": "memory"}` to the request's `tools`. Second you implement a handler in your application for each memory command. That handler must reject any path that lands outside `/memories`, the prefix you map onto real storage such as a per-user directory or database keys. This check is your protection against path traversal, where a request reaches files beyond the memory directory, so design it before you write the rest of the handler.